Ramp limit errors on the Claude API are a risk for scheduled and bulk jobs, since a ramp limit caps how fast an organization's token usage on a model can grow and returns a 429 after a sharp increase. Such jobs should start at a low rate and space their requests evenly rather than send the full workload at once. The Message Batches API is an exception: ramp limits don't apply to it, although it has rate limits of its own.